**The `pivot.claude.ai` callback page in Claude for M365**

The callback page at `pivot.claude.ai` connects two isolated contexts during redirect-based sign-in to the Claude for M365 Office add-ins, such as Google sign-in for Vertex AI. It displays the one-time authorization code so the user can paste it back into the add-in. A bridge is needed because the browser tab that handles sign-in cannot reach the add-in frame's storage. Localhost is not an option either: Office add-ins run inside a sandboxed browser frame hosted by Microsoft 365, where no local web server exists to receive a loopback redirect. The redirect has to target a registered HTTPS URL.